**Q: We resell Claude with Enterprise Frontier Safeguards, and one customer's `storage` feature won't leave `inactive`. Their status also still says `pending`. What's going on?**

Look at when you marked that customer. On Claude Platform, a feature covered by a customer's Enterprise Frontier Safeguards (EFS) approval, such as `storage`, can remain `inactive`. The known cause is a mark made while your organization had only the zero data retention (ZDR) terms. A mark like that leaves `storage` at `inactive`, and the customer's EFS status can sit at `pending`.

If that history doesn't match, take it to your Anthropic account team. Platforms that have no account team should contact the Anthropic sales team at https://claude.com/contact-sales.